`ARG IMAGE` makes one Dockerfile serve both Claude Enterprise MCP tunnel images, `tunnel-gateway` and `tunnel-client`, because `FROM ${IMAGE}` takes its base from the build argument. The file adds a forward proxy's certificate authority (CA) certificate to the image and belongs in the same directory as `forward-proxy-ca.crt`. Its four lines are:

```dockerfile
# check=skip=InvalidDefaultArgInFrom
ARG IMAGE
FROM ${IMAGE}
COPY --chmod=644 forward-proxy-ca.crt /etc/ssl/certs/forward-proxy-ca.crt
```